**`excludeDynamicSections` applies only to the preset object**

`excludeDynamicSections` (`exclude_dynamic_sections` in Python) removes per-user context from the system prompt in the Claude Agent SDK, but it works only on the preset object form, the object with `type` set to `"preset"` and `preset` set to `"claude_code"`. If you pass a custom prompt instead of the preset, the SDK ignores the option. It requires TypeScript SDK v0.2.98 or later, or Python SDK v0.1.58 or later. A valid TypeScript placement looks like this:

```typescript
systemPrompt: { type: "preset", preset: "claude_code", excludeDynamicSections: true }
```